**Git MCP server**

The Git MCP server (`mcp_server_git`) is a Model Context Protocol (MCP) server that teaches an agent to work with a local Git repository. Adding it to an agent built with the Claude Agent SDK supplies 13 Git-specific tools. With them, the agent can examine commit history, check file changes, create branches and even make commits. Because some of these tools change the repository, the agent becomes an active participant in the development workflow and not only an observer of it.